**Allowed the device, yet still asked about launching**

Ingrid, building a ferry timetable app, gave Claude permission to use a simulated iPhone this morning. Claude now taps through screens freely, but she was asked to approve starting the app and suspects her permission didn't save.

It did save. In Claude Code Desktop's iOS Simulator pane, allowing a device lets Claude's actions on it, such as tapping, typing, and taking screenshots, run without prompts. Launching the app is separate: Ingrid approves it as her session's permission mode requires, because Claude can run any app it names. Strict sandbox mode can block launching altogether.

The pane is in public beta on macOS for Pro, Max, Ultra, Team, and Enterprise plans, with two exclusions: Enterprise organizations with a HIPAA configuration enabled, and third-party providers.